Microsoft Foundry deployments hosted on Azure never receive images from Model Context Protocol (MCP) tools through the MCP connector, the beta feature that connects the Claude Messages API to remote MCP servers. Three other conditions have the same fixed result: the request omits the `mcp-client-2026-11-21` beta header, the tool reports an error, or the model is Claude Mythos Preview or a Claude 4.7 or earlier model. Any one of the four is enough for the API to leave the images out.